Re-enabling an OpenTelemetry destination that Anthropic's API has disabled is a job for the Console or the API, because Terraform leaves that status untouched. A replacement is the alternative:

```shell
terraform apply -replace
```

This command yields an enabled destination, but only after removing the existing one, and if the API then rejects the new destination, export stops. The value that tells you whether deliveries are being received is the read-only `state` attribute on the Anthropic Terraform provider's `anthropic_telemetry_destination` resource.